**Q: What am I supposed to do with the `next_page` string at the bottom of the Claude Compliance API remote session response? I'm used to page numbers.**

It's a token, not a number. Process the sessions in `data`, then send the `next_page` value as the `page` query parameter on your next call to `GET /v1/compliance/apps/sessions/remote`:

```bash
curl --fail-with-body -sS -G \
  "https://api.anthropic.com/v1/compliance/apps/sessions/remote" \
  -H "x-api-key: $ANTHROPIC_COMPLIANCE_ACCESS_KEY" \
  -H "anthropic-version: 2026-10-21" \
  --data-urlencode "page=page_AAEfMk93cXpYdGxrZXk"
```

Repeat until `next_page` comes back `null`. Each page holds at most `limit` sessions, which defaults to 100 and tops out at 500. Under the default `order_by=created_at`, the newest sessions come first. This cloud session list is available only to Claude Enterprise organizations, with some product coverage in beta.